The founder of an implant startup knows what can happen during surgery but is unsure what her trial protocol should say about harms that might appear years later, when little is known about her new device. The clinical-trial-protocol skill in Anthropic's anthropics/healthcare repository handles this under long-range risks, part of the Known Potential Risks subsection of protocol Section 2.3. It tells Claude to list 3-5 potential long-term risks.

For devices like hers, the skill names chronic foreign body reaction, late device failure and long-term tissue changes. For drugs, it names chronic toxicities (cumulative organ damage), immunosuppression, secondary malignancies and reproductive risks. It also tells Claude to acknowledge unknown risks for novel interventions, so a protocol for a new implant says plainly that some risks are not yet known. The README describes the generated protocol as preliminary and says professional consultation is required.